Traces from Anthropic stopped arriving at a research group's collector, and Oleksandr, the group's systems administrator, needs to learn whether a colleague turned the export off on purpose or the service did it after a problem.

He reads `items.state` in the Anthropic Terraform provider's `anthropic_telemetry_destinations` data source, which lists telemetry destinations, the endpoints that receive traces. The `state` attribute says whether a destination receives deliveries and has two nested attributes, `enabled` and `disabled`.

```hcl
data "anthropic_telemetry_destinations" "all" {}

output "states" {
  value = data.anthropic_telemetry_destinations.all.items[*].state
}
```

Inside `disabled`, the read-only `reason` shows whether a caller or the API disabled the destination and, when the API did, why. Its nested attributes are `caller`, `invalid_address`, `redirect` and `sustained_failure`. If the API disabled it, Oleksandr enables it again through the Console or the API, since Terraform does not change `state`.